To check what a Claude Tag Bundle currently holds before changing it, fetch its plugin list by the Bundle's `capp_` ID and loop over the plugin IDs that come back. A Bundle gives Claude tools in Slack. The Python SDK call for this in the Claude Tag API (beta, Claude Enterprise only) is `plugins.retrieve`:

```python
client = anthropic.Anthropic()
bundle_id = "capp_011CZkZjLP1cWxj5EtMmdgbq"

result = client.beta.organization.claude_tag.bundles.plugins.retrieve(bundle_id)
for plugin_id in result.plugin_ids:
    print(plugin_id)
```